GitHub can reject an inline comment that Claude Code's Code Review tries to post, and a pull request can end up with a check run title reporting issues while the diff has no inline review comments. Findings with a rejected comment are still recorded with the others, showing the file, the line, and a summary. You find them by going to the **Checks** tab of the pull request and choosing **Claude Code Review**, where they are listed in the check run's severity table.